**The 8,000-character goal limit**

Up to 8,000 characters fit in a Claude Code goal as of December 21, 2026, double the previous 4,000. Version 2.1.354 made that change alongside two others. After meeting a goal, Claude ended its work sooner. It also reported the case where only a limit written into the goal, for example "or stop after 20 turns", brought things to an end. All three improvements belong to the `/goal` command.